The trace from `--debug`, the flag of the Claude API's `ant` CLI that prints the HTTP request and response, is written to stderr. Standard output does not carry it. Redirecting with a plain `>` therefore misses the trace, while the shell's `2>` operator, which redirects standard error, captures it. API keys are redacted in what gets saved.

```bash
ant --debug beta:agents list 2> trace.txt
```